One way to see which plugins a Claude Code marketplace offers is to read its catalog directly on GitHub. Go to the marketplace's repository, such as `anthropics/claude-plugins-official` for Anthropic's official one, and open the file that defines the catalog. In Claude Code, a marketplace means a catalog of plugins that a repository defines in that one file, whose path is `.claude-plugin/marketplace.json`.